# Worked example: Priya switches from 3P mode to standard Claude Desktop

Priya's laptop is configured by MDM, and the migration to Claude Enterprise is not turned on. She spends the morning in Claude Desktop on third-party (3P), then switches to standard Claude Desktop and signs in to claude.ai.

1. **She looks for the morning's chats and tasks.** They don't appear. The standard mode doesn't show, import, or upload chats, tasks, projects, or memory from the 3P application-data directory. It does read and write some settings files there, such as her choice of mode.
2. **She opens Code.** Her 3P Code session isn't listed. The standard mode read its record in `claude-code-sessions/`, so it neither lists the session nor deletes its folder.
3. **She runs `/stats`.** The figures include the morning's session and her terminal work, because both modes and Claude Code in the terminal keep transcripts in `~/.claude/`.
4. **She uses a skill in Code.** It is available, as are her hooks, plugins, permission rules, trusted folders, and MCP servers, since `~/.claude/` and `~/.claude.json` are shared. Her MCP server sign-ins from **Code** are in Claude Code's own credential store, which is shared too.
5. **She looks for a connector added outside Code.** It isn't loaded, and neither are plugins or extensions added that way. From `managedMcpServers`, only a built-in Microsoft 365 connector set in the device's managed profile loads.
6. **She switches back.** Her connector sign-ins made outside **Code** were never revoked, and 3P mode uses them again. Devices configured by a local file or a bootstrap server behave the same way.